The PDF Viewer connector, a demo listed in the Claude marketplace on claude.com, has a single entry under the Tools heading of its listing. That entry is:

```
display_pdf
```

No other tool appears there. PDF Viewer itself is described as an interactive viewer that renders PDFs from a limited set of allowed URLs, such as arxiv.org, a limit that its listing attributes to security reasons.